Uploaded files don't come over when you leave Claude Enterprise for Claude Desktop on a third-party provider (Claude Desktop on 3P), so collect the originals from your projects and chats first. While in claude.ai, also save the PDF, PowerPoint, Excel, and Word files Claude made, and export any artifact you need in a different format. Put your memory and Instructions for Claude, labeled Instructions in the newer Settings layout, in a local file. Get your skills from Customize > Skills and write down your connectors. These tasks make up the "before you move" part of the user checklist.